**Q: I keep seeing "prompts" listed as something an MCP server can offer. Isn't a prompt just whatever text the user types?**

In MCP (Model Context Protocol), the word has a more specific meaning. A prompt is something the server defines: a set of user and assistant messages that an MCP client can use. A server that works with documents, for example, might define a prompt named "format" that rewrites a document's contents in Markdown.

Three qualities are expected of these prompts. They should be high quality, they should be well-tested, and they should be relevant to the overall purpose of the MCP server that defines them. The server author writes the messages, and the client retrieves them and puts them to use.